**Q: I have a Max subscription, but I assume Claude Code Action's manual setup only accepts an API key as the repo secret. Is that right?**

No, an API key is only one of two choices. When you set up Claude Code Action (`anthropics/claude-code-action`) manually for the direct Anthropic API, you add one of these repository secrets:

- `ANTHROPIC_API_KEY`, for API key authentication
- `CLAUDE_CODE_OAUTH_TOKEN`, for OAuth token authentication

Pro and Max users can generate the OAuth token by running this command locally:

```
claude setup-token
```

As a Max user, you can run that command on your machine and save the resulting token in the repository's GitHub Actions secrets as `CLAUDE_CODE_OAUTH_TOKEN`. Completing the manual setup requires repository admin rights.